`claude_security_finding_updated` is an activity type in the Compliance API feed, `GET /v1/compliance/activities`. It records that a Claude Security finding was resolved or reopened, either by a user or by an automated Claude Security process. An automated process appears as a system actor whose service field names the process. The `action` field gives the state change: `"reopened"`, `"resolved"` or `"unspecified"`. The finding is identified by `finding_id` (such as "find_...") and its scan project by `scan_project_id` (such as "spj_...").